**Q: I'm alerting on `desktop_local_policy_check_failed` in our collector to catch devices where our Claude Desktop policy gets replaced. Will that cover WSL sessions too?**

A Code session in WSL reports under a different event name, so add a second alert. When Claude Code in WSL answers that it doesn't apply your Claude Desktop policy values and a limit from your policy is missing, your collector receives `desktop_ssh_policy_check_failed` with the attribute `backend_kind` set to `wsl`.

The event name says `ssh` because WSL shares it with the remote host check for sessions over SSH. Filter on `backend_kind` equal to `wsl` to pick out the WSL cases. The WSL check requires Claude Desktop 18.19841.0 or later.